**Reply to a request for a weekly Security posture digest**

Hi Tomas,

A Monday digest is feasible, with limits that you should know before we build it. When someone in our organization records an attestation for a security control on the Security posture page, or changes or clears one, the Compliance API's Activity Feed logs an `org_security_control_attestation_updated` activity. We can forward those to our SIEM (security information and event management system) and summarize them from there. Taking your wish list item by item:

1. **"What changed this week."** We can list the activities that we received. An empty list is no proof of a quiet week. Anything done while the Compliance API was switched off is missing for good, as is anything from before the feed began recording these activities for us. Rarely, any other change can go unrecorded too.
2. **"Where each control stands today."** This belongs to the Security posture results endpoint, which returns current results. It may leave out a control that appears in an activity, so the two sections of the digest will sometimes name different controls.
3. **"What expired."** An activity's `review_date` is an ISO 8601 date, the UTC day on which the attestation is due to end. Only some end dates produce an activity when they arrive, so I would compare stored dates with the calendar and not wait for an event.
4. **"The reviewer's comment."** We cannot get it here. The feed holds neither the text nor a flag saying that a comment exists. Editing a comment requires another save, and that save is indistinguishable from any other same-value save.
5. **"Warn me if the page gets disabled."** I would not promise this. The feed misses some of the times that the Security posture page is turned off or on, so a detection rule is unreliable for it.

Regards,
Ines